Onboarding and offboarding requests can be handled from Claude through six tools. On the offboarding side these are `createOffboardingRequest`, `fetchOffboardingRequests` and `fetchOffboardingRequestTickets`. For onboarding, the set is `createOnboardingRequest`, `fetchOnboardingRequests` and `fetchOnboardingRequestForm`. They come with the Freshservice plugin, which is listed in the Claude marketplace on claude.com for managing IT service requests, incidents and assets.